**Q: Okay, I've picked the service I want to connect and read up on MCP. What should I work out about its API before I start writing tools?**

The mcp-builder skill, Anthropic's guide to MCP (Model Context Protocol) servers in the anthropics/skills repository, splits the planning step in two. First, understand the API: review the service's API documentation to identify its key endpoints, authentication requirements and data models, using web search and WebFetch as needed.

Tool selection comes second. The skill says to prioritize comprehensive API coverage and to list the endpoints to implement, starting with the most common operations. This planning is the last step of the skill's first phase, Deep Research and Planning, and implementation follows as Phase 2.